Drone photos of 120 rooftops were under review when the survey company's session failed, and it has stayed quiet since. The developer's habit is to open a fresh session and resubmit everything.

The existing session on Claude Managed Agents (beta) can be recovered instead. It is idle with `retries_exhausted`, meaning the agent's turn failed on an error that ran out of retries or can't be retried. The server sometimes starts a new turn by itself, when a workflow run (the execution of the agent's program for running many agents) ended with its result unread. If the session stays idle:

1. Read the `session.error` event that preceded the idle.
2. Fix the cause, for example a billing failure.
3. Either send a `user.message`, or read each run's `result` yourself.

A run's `result` arrives on its `workflow_run.status_ended` event.